**Decision guide: checking a finding before it is written up**

These questions follow the cautions that the statistical-analysis skill gives Claude. The skill belongs to the data plugin in Anthropic's anthropics/knowledge-work-plugins repository, which supports SQL queries, data exploration, visualization and dashboards.

**1. Was the pattern measured across groups or across individuals?**
If the data points are aggregates, such as one value per country, the result describes those aggregates. The skill notes that aggregate trends may not apply to individuals. A finding of the form "Countries with higher X have higher Y" does not mean "individuals with higher X have higher Y", and treating the two statements as equivalent is called the ecological fallacy.

**2. Is the conclusion about to be applied to a single case?**
When a group-level result is being used to say something about one individual, the skill instructs Claude to be careful. The group trend may hold while the individual does not follow it.

**3. Is an uncertain estimate written as one exact figure?**
False precision means stating a number more exactly than the evidence warrants. To avoid it, Claude is told to prefer a range to a point figure. The skill's sample wording, for a forecast of churn (the loss of users or customers), is "We expect churn between 4-6% based on historical patterns".

**4. Does the number carry more digits than it needs?**
Appropriate rounding is the skill's other remedy for false precision. In its comparison, "About 5%" is often more honest than "4.73%".

Questions 1 and 2 test whom a finding describes, while questions 3 and 4 test how exactly it is stated.